**Score merging in `run_test_case`**

`run_test_case` is where the Claude Academy course "Claude with Google Cloud's Vertex AI" merges its two graders' results. It calls `grade_by_model` (the model grader, which judges task following) and takes the `"score"` value from the result. It then calls `grade_syntax` (the code grader's syntax check) and averages the two numbers. The Python lines are:

```python
model_grade = grade_by_model(test_case, output)
model_score = model_grade["score"]
syntax_score = grade_syntax(output, test_case)

score = (model_score + syntax_score) / 2
```